Kwame maintains the image library for a regional cycling club's newsletter. Race photos arrive with messy identifiers, some need their details checked or changed, and old shots have to go. He wants to know whether connecting Cloudinary to Claude covers the life of a single file from start to finish. The Cloudinary connector in the Claude marketplace lists six tools that act on assets:

```
upload-asset
asset-public_id-rename
asset-update
get-asset-details
delete-asset
delete-derived-assets
```

Going by their names, they add a file, rename its public ID, update it, fetch its details, delete it, and delete derived assets. Deleting an asset and deleting derived assets are separate tools, so Kwame should note which one a cleanup calls for.